**Briefing: the Bitdefender connector for Claude**

The Bitdefender connector is listed in the Claude marketplace on claude.com, where its page carries an "Add to Claude" button. Its listing describes it as a collection of free tools and gives them a protective purpose: according to the listing, they help users avoid malware, phishing attempts and counterfeit websites.

**What the collection includes.** Five features are named in the listing's description of the connector:

- Link Checker
- Phone Number checker, which the listing labels simply "Phone Number"
- Password Generator
- Digital Footprint Checker
- Product Recommendations

**What the connector exposes.** Under the heading "Tools", the listing gives six identifiers, each written in lowercase with hyphens between the words. In the alphabetical order in which they appear, they are `digital-footprint-checker`, `get-product-details`, `link-checker`, `list-products`, `password-generator` and `phone-number-checker`.

**How the tools group by name.** Three of the six identifiers end in "checker" and cover links, phone numbers and a digital footprint. One, `password-generator`, is named as a generator. The remaining two, `list-products` and `get-product-details`, begin with a verb and refer to products.

Anyone summarizing the Bitdefender connector should keep two counts apart, because the description names five features while the tool list has six entries. The statement about avoiding malware, phishing attempts and counterfeit websites is the listing's own claim about the free tools.